# Worked example: estimating a year on the Claude Enterprise plan

A finance lead is drafting a budget for 60 people on the usage-based Claude Enterprise plan. About half will mostly chat with Claude, and the others will spend their days in Claude Code and Cowork.

**Step 1: seats.** The lead does not need to split the group into tiers, because Enterprise has one seat type. Every seat opens Claude on web, desktop, and mobile, plus Claude Code and Cowork. Seats are priced per user per month and billed annually, so with a monthly seat price of S, the seat line is 60 × S × 12. The lead notes that Anthropic may change price and plans at its discretion.

**Step 2: usage.** An early draft stopped after step 1, on the assumption that seats include some usage. Enterprise pricing differs from Team plan pricing here: the seat fee buys access only. All tokens consumed in Chat, Claude Code, or Cowork are charged separately at standard API rates, so the budget needs a second line that depends on real consumption.

**Step 3: who pays.** Usage by each of the 60 members is metered, and the charge goes to the organization. No token allowance exists to divide among them, which means the Claude Code group cannot crowd out the chat group, however much it uses.

**Step 4: predictability.** To keep the second line near the forecast, the lead asks an admin to set spend limits. The admin can set them for the organization as a whole and for individual users.

Annual estimate: (60 × S × 12) + usage at standard API rates.